**Lazy authentication**

Lazy authentication is a sign-in flow for an MCP (Model Context Protocol) server used as a connector in Claude. It fits servers where some of the tools work without the user's account. With it, people can use those account-free tools right away, and they sign in only at the point when Claude reaches a tool that needs their account.